**Q: Quick reference on why AI is great at some things and weak at others?**

Use "The 4 Properties of AI," a tutorial in Claude Academy's "How AI works" collection. It gives a full overview of the 4 properties of AI, and it is meant as a quick reference for understanding the things that make AI capable in some situations and limited in others. The tutorial is in the collection's second part, "Capabilities and limitations." Next to it is "AI capabilities and limitations," which builds a mental model of what large language models can and cannot do.